**Allow rules that don't take effect in a mounted worktree**

When a worktree or submodule is mounted into a container and Claude Code runs there through the SDK or with `-p`, local allow rules stay inactive until the folder has been trusted. This condition came with version 2.1.325, published November 13, 2026, and it concerns the allow rules in `.claude/settings.local.json`.